**When the refusal was about the summary, not the turn**

Most refusals on a Claude API message thread (beta) call for a new thread without the offending turn, because the server might already hold that turn. One kind is exempt: a refusal of the summary produced during compaction, after which the API has stored nothing. You can tell this kind apart by inspecting the refused response. If it has `stop_reason: "refusal"` and also contains a `compaction` block, the summary was what got refused, so skip the standard after-refusal steps.